Users of a financial-modeling assistant may want to see progress while Claude reasons through a hard question. An application on the Claude API can put a summary of Claude's reasoning on screen as it comes in and show the final answer after it. This approach is known as streaming thinking summaries, and it builds on thinking, the Claude Platform feature that lets Claude reason through a problem before it answers.